Amara, a database administrator, gets a ticket asking for "somewhere to keep session state" for Claude apps gateway, the private endpoint that Claude Code users sign in to. Nobody has told her the engine, size or network placement.

Anthropic's AWS example, a working example rather than a supported production deployment, uses Amazon RDS for PostgreSQL 16. A DB subnet group places it in the private subnets, and it has no public address and encrypted storage:

```bash
aws rds create-db-instance --db-instance-identifier claude-gateway-db \
  --engine postgres --engine-version "$PG_VERSION" \
  --db-instance-class db.t4g.micro \
  --allocated-storage 20 --db-name claude_gateway \
  --master-username gateway --master-user-password "$PGPASS" \
  --db-subnet-group-name claude-gateway-db \
  --db-parameter-group-name claude-gateway-db \
  --vpc-security-group-ids "$DB_SG" \
  --no-publicly-accessible --storage-encrypted
```

`PG_VERSION` is 16, `PGPASS` is a generated password, and `DB_SG` is the Postgres security group. The subnet group and parameter group are created first. The password argument shows in the process table and audit/EDR logs, so on a shared or monitored host she passes it via `--cli-input-json` from a `0600` file.